Three resources must exist before a workload can federate with the Claude API: a federation issuer, a service account, and a federation rule linking the two. Teams that want to manage them from code can use the Admin API. To have all three created in one guided pass, followed by an end-to-end check of the connection, go to `platform.claude.com/keys/workload-identity` in the Claude Console. On that Workload identity page, select **Connect workload** to start the Workload Identity Federation wizard.